An old certificate authority (CA) that an install is still serving can account for an unfamiliar entry on an MCP tunnel's page in Claude Enterprise. Ruling that out is the opening move of Revoke an unused certificate, which you work through alongside an Owner. If the entry has no explanation even after the check, revoking it is not the end of the matter, and you also carry out the steps to respond to a compromised MCP tunnel.